A supply chain lead reads Claude's answer about gasket quotes in a chat window and wonders why there is no price table, while two whole emails are printed out. The supplier-quote-request skill of Claude for Manufacturing makes the comparison reply a short prose summary: the recommendation, the tradeoff, the open requirements and the next-step question. It has no tables because the table is on the saved page, `sourcing-output/bid-comparison.html`. Every draft email is in the reply in full because a draft is something the buyer sends. Each sits between its delimiters, with `HELD` replacing `SENDABLE` when the draft is held:

```
=== SUPPLIER EMAIL — SENDABLE — <supplier> ===
=== END ===
```

If the lead asks about the bids, such as "walk me through Example Plating at 200", the skill has Claude answer in full in the reply.